**Anthropic finance plugin, variance-analysis skill: which ways of splitting a variance does it cover?**

Four techniques are laid out in the variance-analysis skill from anthropics/knowledge-work-plugins. Price/volume decomposition applies to revenue, cost of goods and other metrics expressible as Price x Volume. Rate/mix decomposition handles blended rates across segments with different unit economics. Headcount/compensation decomposition covers payroll and people costs. Spend category decomposition is for operating expenses when price/volume is not applicable. Each technique takes the gap between an actual figure and its comparison figure and attributes it to drivers. The skill states that it does not provide financial advice and that qualified financial professionals should review every analysis before reporting.